**Q: My understanding is that TRES Finance onboarding is blocked after the address export until I've labeled every address. Correct?**

No. Step 6 of the `tres-onboarding` skill, in the TRES Finance plugin for Claude Code, exports unidentified external addresses to an XLSX workbook that you review and fill in offline. For that reason the skill tells Claude to offer to pause the onboarding there and resume later, which you can do by saying "continue onboarding". Pausing is an offer, and you can decline it. If you want to continue immediately, perhaps because you will label the contacts later, the flow skips to Step 8 (Rollup Rules), passing over the contact import in Step 7.